An extra guest pass from Claude's Holiday 2026 promotion gives a friend who is new to paid Claude 7 days of Pro. After those 7 days, the plan renews at Pro's regular price where the friend lives, unless the friend cancels. If the friend goes on to pay for a plan, the Max or Ultra subscriber who gave the pass gets $10 in usage credits, which expire one year after they are received. The Guest Pass Terms apply.